A bootcamp student, Farid, tested his choice of reviewing model and got a mismatch: the log names a model he didn't ask for. He has started swapping in other model IDs at random to see what sticks.

Claude Code records the reason in the same log. Farid set `CLAUDE_CODE_AUTO_MODE_MODEL` (v2.1.302 or later) to choose the classifier, the model that reviews actions in auto mode, and started his test this way:

```bash
claude --permission-mode auto --debug-file classifier-debug.log
```

After Claude ran `curl https://example.com`, the `classifier_request_started` line showed a different model after `model=`. His next step is to search `classifier-debug.log` for `ignoring CLAUDE_CODE_AUTO_MODE_MODEL`. That entry gives the reason his model wasn't used and any step he should take.